A security engineer reviewing an agent deployment asks a pointed question: the agent can run any shell command, so what stops it from reading a powerful credential out of its own container and grabbing other people's jobs?

The Daytona demo in anthropics/claude-quickstarts answers by keeping that credential out of the container. The environment key, used to poll the self-hosted environment's work queue, stays on the host that runs `daytona_webhook.py`. The README's reasoning matches hers: the agent runs arbitrary bash, so whatever the sandbox holds, the agent can read.

Each Daytona sandbox gets the work item's per-session `secret` and nothing else. The sessions token inside that secret is scoped to that one session, so even a leaked token cannot claim another session's work.